Phrases such as "delayed until next quarter," "pushing to Q3," or "we'll sign by end of month" indicate that a deal's timeline may have changed. If the most recent email or meeting carries a revised timeline that disagrees with the HubSpot `closedate` value, Claude is to flag the deal and suggest a new date, with the current date shown beside the proposed one. That is the close-date check in `crm-autopilot`, one of the skills in Anthropic's small-business plugin.